**We have three agents pointing at one vault with a `wag` credential, and each runs lots of sessions. Is the access token per vault, per agent, or per session?**

It's per agent, per credential. With workload authorization grants (beta) in Claude Managed Agents, every agent receives a separate access token for each `wag` credential it uses. Your three agents would hold three different tokens for that one credential, even though they share the vault.

Sessions don't get tokens of their own. Every session of a given agent that uses the credential works with that agent's single token.

Two cases borrow a token: an inline agent and an outcome evaluation both use the token belonging to the session's agent.